**Q: How long is Claude 101, and how many lessons?**

Claude 101 has 13 lessons and 1 quiz, and it takes about 2.5 hours. Among the three "Start here" courses in Claude Academy's Claude for higher education collection, it has the most lessons: AI Fluency for students has 5 and AI Fluency for educators has 4. It is not the longest in time, however, because AI Fluency for students runs about 3 hours. Over its 13 lessons, Claude 101 teaches how to use Claude for everyday work, from a first conversation and effective prompting to projects, artifacts, skills, and connected tools.